**Q: We run an OpenTelemetry collector. Which Claude API call tells Anthropic to send our organization's traces to it?**

Use Create a Telemetry Destination, one of the Claude API's beta organization endpoints: `POST /v1/organizations/telemetry_destinations`. It registers an OpenTelemetry destination for your organization, meaning an OTLP/HTTP endpoint that the API delivers spans to. A minimal request body names the collector's base URL and the workspaces to cover:

```json
{
  "endpoint_url": "https://gateway.example.com",
  "workspaces": {"type": "all"}
}
```

The response is a `BetaTelemetryDestination` object. Its `type` is always `"telemetry_destination"`, and its `id` is the destination's unique identifier, in the form `tdst_...`. The same object reports the destination's state, its trace settings and the workspaces it covers.